**What a workflow orchestration script can access**

The orchestration script of a Claude Code dynamic workflow is JavaScript that Claude writes and the runtime executes in the background. It spawns agents, holds their results in variables and applies logic such as filtering, loops and verification passes. It cannot touch your filesystem or your shell. Only the agents it spawns can do that, working in the session's working directory with the tool allowlist you configured. Dynamic workflows require Claude Code v2.1.154 or later.